**After my customer links their profile in Anthropic's Verification Portal, where's the redirect or callback?**

I send customers an enrollment link and want to show a "done" screen afterward.

There is neither. On Claude Platform, a user profile identifies one end customer's traffic, and the Verification Portal at `portal.anthropic.com` is where that customer links the profile to their own Anthropic organization. Once they finish, they stay in the portal, with no redirect to your product. Anthropic also sends your platform no notice that linking happened. Handle this in your own interface: when you hand over the enrollment link, include a line asking the customer to come back to your product when they are done.